Worried that a headcount would be cut short, a developer at a ceramics-class booking site began writing a loop to request members of the Anthropic organization ten at a time and stitch the batches together.

The Python SDK already does that for the Admin API's member list. `limit` sets the page size, not a total, and the iterator fetches further pages as the loop proceeds:

```python
for user in client.beta.organization.users.list(limit=10):
    print(f"{user.id}: {user.email} ({user.role})")
```

This prints every member's `id`, `email` and `role`, however many more than ten there are. Code that wants only ten has to leave the loop itself. Other tools behave differently: `ant beta:organization:users list --limit 10` in the CLI caps the results, and `GET /v1/organizations/users?limit=10` with curl returns one page per request.